**Nobody has told me what we can spend per request to get faster. What limit do I work to?**

Assume no extra cost. That is the default in latency optimization of a Claude API application when no cost limit has been set: total cost per task stays at or below today's. Don't delete the paid options from your write-up, though. A lever such as fast mode or pre-warming that exceeds the limit is still described with its price and labeled "above your cost limit". Because the limit in your case is the default and nobody chose it, the label should say so. Relaxing the limit is the application owner's call, and the listed prices show what that would involve.